WebSocket streaming provides "the best balance of latency and quality" for a voice assistant built from ElevenLabs' speech processing and Claude's responses, according to the ElevenLabs <> Claude cookbook in Anthropic's claude-cookbooks repository. The reasons for that claim, along with the tradeoffs between the different streaming approaches, are taught in the cookbook's interactive tutorial, the Low Latency Voice Assistant Notebook.